Claude Managed Agents shortens agent infrastructure setup, according to Vibecode CEO Ansh Nanda in Anthropic's Vibecode case study. "Before Claude Managed Agents, users would have to manually run LLMs in sandboxes, manage their lifecycle, equip them with appropriate tools, and oversee their execution — a process that could take weeks or months to set up," he said, with LLMs meaning large language models. "Now, with a few lines of code, users can spin up that same infrastructure at least 10x quicker than before." Nanda expects the shift to drive a new wave of AI-native applications built by developers and vibe coders alike.